**Four connector categories of the design plugin, compared**

The design plugin in Anthropic's knowledge-work-plugins GitHub repository sorts the tools that it can connect to into categories. For each category, its CONNECTORS.md file gives a placeholder (the `~~` name that plugin files use for the connected tool), the MCP servers included with the plugin, and other products that can fill the role. The number of included servers varies, as four of the categories show.

| Placeholder | Included MCP servers | Other options |
|---|---|---|
| `~~project tracker` | Linear, Asana, Atlassian (Jira/Confluence) | Shortcut, ClickUp |
| `~~chat` | Slack | Microsoft Teams |
| `~~knowledge base` | Notion | Confluence, Guru, Coda |
| `~~product analytics` | none | Amplitude, Mixpanel, Heap, FullStory |

Project tracking has the most included servers: three, for Linear, Asana and Atlassian, with the Atlassian entry covering Jira and Confluence. Shortcut and ClickUp are the listed alternatives.

Chat and knowledge base each come with one server. Slack is the included chat server, and Microsoft Teams is the single alternative named for that category. Notion is the included knowledge base server, with three alternatives: Confluence, Guru and Coda. Confluence thus appears in two rows, once inside the included Atlassian entry for project tracking and once as another option for the knowledge base.

Product analytics sits at the other end. It is the only category in the design plugin for which no MCP server is included, and its four products, Amplitude, Mixpanel, Heap and FullStory, are all listed as options.